**Annotated listing: Claude, `IChatClient` and an MCP server in one C# program**

Three libraries meet in the program below. The Anthropic C# SDK calls the Claude API, `Microsoft.Extensions.AI.Abstractions` defines the shared `IChatClient` interface, and the MCP C# SDK (`ModelContextProtocol`) supplies tools from an MCP server.

```csharp
using Anthropic;
using Microsoft.Extensions.AI;
using ModelContextProtocol.Client;

AnthropicClient client = new();                                   // (1)

IChatClient chatClient = client.AsIChatClient("claude-opus-5-6")  // (2)
    .AsBuilder()
    .UseFunctionInvocation()                                      // (3)
    .Build();

McpClient learningServer = await McpClient.CreateAsync(           // (4)
    new HttpClientTransport(new() { Endpoint = new("https://learn.microsoft.com/api/mcp") }));

ChatOptions options = new() { Tools = [.. await learningServer.ListToolsAsync()] };  // (5)

Console.WriteLine(await chatClient.GetResponseAsync("What is a with expression in C#?", options));  // (6)
```

1. The client is configured from the `ANTHROPIC_API_KEY`, `ANTHROPIC_AUTH_TOKEN` and `ANTHROPIC_BASE_URL` environment variables.
2. `AsIChatClient` takes the model ID and exposes the client through the interface. The Anthropic SDK provides this implementation so that `AnthropicClient`, and also `Anthropic.Services.IBetaService`, can work with other libraries built around the same core abstractions.
3. The builder chain adds function invocation, and `Build` produces the final `IChatClient`.
4. `McpClient.CreateAsync` receives an `HttpClientTransport` whose `Endpoint` is the server's address.
5. `ListToolsAsync` returns the server's tools, and the spread syntax `[.. ]` copies them into `ChatOptions.Tools`. The MCP tools are used directly, with no conversion step between the two SDKs.
6. `GetResponseAsync` takes the prompt together with the options that carry the tools, and the program prints the awaited result.